**`A check on the host didn't finish.`**

`A check on the host didn't finish.` can appear when Claude Desktop fails to resume a saved session in an SSH remote session. Its details read `Claude Code wasn't started, because a check on the host didn't finish.` The first step is for the user to try again. If the message comes back and the host has a launcher, through which Claude Code is started, check that launcher.